**Does adding a second MCP server to a live tunnel mean uninstalling the Helm release and installing again?**

No reinstall is needed. On an MCP tunnel deployed with Anthropic's Helm chart (research preview on Claude Platform), routine changes such as routes, replica count or NetworkPolicy go through an upgrade. Add the new route under `gateway.config.routes` in `values.yaml`, then run:

```bash
helm upgrade mcp-tunnel \
  oci://us-docker.pkg.dev/anthropic-public-registry/charts/mcp-tunnel \
  --version 2.1.0 \
  -n mcp-tunnel \
  -f values.yaml
```

Keep `--version` on every `helm upgrade`. Leave it off and you can pull a newer chart without intending to. Pass a complete `values.yaml` as well, since `--reuse-values` can silently leave deleted routes in place.